For a hiking-trail planner, a developer jots down three needs: only park-service sites, searches tied to the hikers' area, and a ceiling on how much of a long trail report gets read. She is unsure which tool each belongs to, and the browser form seems to cover just the first. Claude Managed Agents divides the web tool settings this way:

| Setting | Tool |
|---|---|
| `allowed_domains`, `blocked_domains` | `web_search` and `web_fetch` |
| `user_location` | `web_search` only |
| `max_content_tokens` | `web_fetch` only |

The park-site list goes on both tools' entries as `allowed_domains`, since each tool keeps its own list. The location goes on the `web_search` entry, and the text cap goes on the `web_fetch` entry. In the Console, the agent form has allow/block-list controls, which explains what she saw. `user_location` and `max_content_tokens` are set in the agent's **Raw** view.